The `tres-onboarding` skill of the TRES Finance plugin for Claude Code lets the user skip any of its eight steps that is not relevant. Its examples include balance validation (Step 3) when there are no EVM wallets, the address export and contact import (Steps 6-7) when contacts are not needed right now, and rollup rules (Step 8) when there are no high-volume wallets. Claude is told to always respect the user's choice and move to the next step.